An engineer is starting a Rust command-line tool that explains confusing server log lines with Claude's help. He has a fresh machine and an empty directory, and he wants to know which dependencies to add before writing any code.

The Anthropic Rust SDK for the Claude API is the crate called `anthropic`, added with `cargo add anthropic`. The quickstart program for it is asynchronous: it awaits the request inside a `#[tokio::main]` function. For that reason the setup also adds the Tokio async runtime, with the `macros` and `rt-multi-thread` features turned on.

```bash
cargo new claude-quickstart && cd claude-quickstart
cargo add anthropic
cargo add tokio --features macros,rt-multi-thread
```

His code replaces the contents of `src/main.rs`, and one command starts the program:

```bash
cargo run
```